Claude Code's startup message `Administrator policy requires a Cloud gateway sign-in on this machine` names the credential configured for the session, says where it's set, and ends with the step that removes it. Following those closing steps fixes the problem. With `ANTHROPIC_API_KEY` set in the shell, it reads:

```text
Administrator policy requires a Cloud gateway sign-in on this machine, but this session is configured with an API key from ANTHROPIC_API_KEY, which a gateway machine does not accept.

To continue: unset ANTHROPIC_API_KEY (or run in a shell without it), then run claude and sign in with /login.
```